**How to Enable Agent Skills in the Messages API and in Managed Agents**

Agent Skills are packaged instructions and resources that give Claude domain-specific expertise. Every Claude model supports them, so the choice of model never blocks this setup. The wiring depends on which API the application uses.

*With the Messages API*

1. Identify the Skills that the request needs.
2. Add an entry for each one to `container.skills`, giving its `type` and its `skill_id`.
3. Include the code execution tool in the same request. Skills run inside that tool's container, so listing them is only half of the setup.

*With Managed Agents*

Two routes are open, and neither uses `container.skills`:

- Attach the skills to the agent through its `skills` array.
- Mount a GitHub repository on the session and load the skills from there.

*Confirm that the platform offers the API*

Both routes, Messages API and Managed Agents, are available for all models on the Claude API, on Claude Platform on AWS, and on Claude Models on Google Cloud (Anthropic managed).

*Check the scripts before shipping to the Claude API*

Skills on the Claude API cannot install packages during execution. Compare every dependency in the Skill's scripts with the list of available packages in the code execution tool documentation, and rewrite any step that relies on a library missing from that list.